**Q: Am I right that multipart uploads to Zoom Events fall under the same scope as ordinary file uploads?**

You are. The classic OAuth scopes reference in the Zoom plugin (Anthropic's knowledge-work-plugins repository) puts both kinds of upload under `zoom_events_file:write`, described as "zoom events file upload". Its associated APIs are Upload events file, Upload events multipart files, and Initiate and complete the multipart file upload. An account-level counterpart, `zoom_events_file:write:admin`, carries the description "zoom events file upload account level" and lists those same three APIs. Whichever of the two permissions an app uses, single-file and multipart uploads are both on its list.